**Q: When tres-tx-story searches TRES for my hash and gets nothing back, it just reports the transaction as missing, right?**

No. The `tres-tx-story` skill, part of the TRES Finance plugin for Claude Code, gives Claude two fallback lookups. The normal query matches the full hash against the `identifier` argument. If that returns 0 results, Claude is told to retry with `identifier_Contains`, using the last 20 characters of the hash. Should that retry also come back empty, Claude strips the `0x` prefix and tries again. The reason for the final step is that hashes on some chains may be stored without the `0x` prefix.